The shadow period in Anthropic's On-Call Kit is a stage in which diagnoses post to a review channel and are graded daily while humans respond to incidents as normal. `eval/replay.md` holds the canonical exit bar: a run of consecutive diagnoses judged helpful by the humans who handled those incidents (the template placeholder is `≥{{10}}`), with zero 🚫 (harmful) grades at any point. Two weeks is the maximum before a mandatory review that extends, fixes or abandons. A quiet channel with only a handful of alerts extends rather than promotes on a tiny sample.